**How do I pick a workspace when calling Claude Models on Google Cloud (Anthropic managed), and can I grant a role on only that workspace?**

The base URL of the request names the workspace on Claude Models on Google Cloud (Anthropic managed). This differs from Claude Platform on AWS, where the `anthropic-workspace-id` header does that job.

As for roles, the grant happens one level up. You assign identity and access management (IAM) roles on your Google Cloud project, so a role applies to every workspace in that project, not just the one you had in mind. If someone must be kept away from particular resources, those resources belong in a separate project.